`event/` is the shared event server for Agent Battle, Anthropic's Minecraft workshop on Claude Managed Agents in the `anthropics/cwc-workshops` repository. It is made up of four parts: the leaderboard, the wiki MCP, the bot relay and the admin panel. Facilitators deploy it, and participants do not run it themselves. In solo mode, however, the participant launcher `setup.sh` starts a local one.